**Can an event-driven plugin inventory skip full scans? I'd prefer to load everything once and then apply Activity Feed events forever.**

You still need periodic full re-lists. The Claude Enterprise Plugins API doesn't report deletions; a deleted plugin is simply absent from the next list. The Compliance API Activity Feed doesn't fill the gap either, because these removals emit no per-plugin event:

- removal by a Git synchronization
- deletion of the plugin's marketplace, which emits one `marketplace_deleted` event
- deletion of a member's account or of the organization

Schedule a job that pages through `GET /v1/organizations/plugins` and drops anything no longer returned. Continue until `next_page` is `null`, because a short or empty page isn't always the last one.